A repeated Claude API request with an unchanged prefix and `cache_control` set can still miss the cache. Timing is one possible cause: the follow-up call may have arrived after the entry's window closed, which is 5 minutes unless a longer duration was requested. Size is another: the content may hold fewer tokens than the given model and platform require. In prompt caching terms, these are the cache lifetime and the minimum number of tokens.